**After calling `client.beta.deployments.create` in Python, must I run my cron string through a parser to learn the next fire times?**

No parser is needed. In the Claude Managed Agents beta, a deployment fires sessions on a schedule, and the response to CreateDeployment already reports the next fire times in `schedule.upcoming_runs_at`. The field is nested inside the `schedule` object, so look there rather than at the top level of the response.

Two more fields come back in that response: `status` and `paused_reason`. Deployments can be paused and unpaused through `deployments.pause` and `deployments.unpause`, so those fields are worth reading next to the upcoming times. The SDK sets the `anthropic-beta: managed-agents-2026-04-01` header on these calls automatically.